**Predicting cell types without re-clustering**

"Faster than re-clustering and more consistent across studies" is how the scvi-tools skill's reference file, in the bio-research plugin of Anthropic's knowledge-work-plugins repository, describes one method of assigning cell types to a new dataset. In that method, a model first learns from reference data that already carries annotations. The pre-trained model then predicts a cell type for the cells of the unannotated query data. The method goes by two names, reference mapping and label transfer.